**Could I disable the server API key on self-hosted Claude Managed Agents today and add single sign-on next sprint?**

The order has to be reversed. The switch is `auth.refuse_server_api_key`, and setting it to `true` needs at least one OpenID Connect issuer listed in `auth.issuers`. Configure an issuer first, or make both edits together.

The default is `false`. With `true`, the server refuses the server API key on every route. The admin CLI is affected as well: each of its commands that takes the key fails from then on, so check which of those commands you still rely on before making the change.

The setting is file only, with no environment variable. Edit the YAML settings file, restart the servers, and confirm that they started.